**Can I keep a Claude Tag Bundle credential to one part of our API, or is it the whole host?**

It covers the whole host unless you narrow it. A credential in a Claude Tag Bundle applies to every path on its hosts, and sending path prefixes is how you limit it. Create one without them and the response shows an empty list, which means that all paths are covered:

```json
{
  "allowed_hosts": ["billing.example.com"],
  "path_prefixes": []
}
```

Methods are a separate matter: Claude can use the credential with every HTTP method, so requests that write or delete are possible as well as reads, as far as the secret itself permits. Give the secret only the access that Claude needs. This applies to the Claude Tag API, a beta limited to Claude Enterprise organizations.